Where does spend from incognito chats go in a report on chat and session tags? It goes to the rows that have no value, together with spend from all other chats and sessions that lacked a value for the tag. Marking the tag as required doesn't make these rows disappear. In the beta Usage and Cost Analytics API on Claude Platform, they are the expected `null` rows of a request grouped by `tags.claude_apps[<key>]`.